**I've finally got Claude Code set up in a way I trust, and now my coworkers all want the same thing. What's the way to share it with them?**

Package it as a plugin. In Claude Code, a setup you trust can be turned into a plugin that your whole team can install. Claude Academy's course Claude Code in Action teaches this under verifying and sharing, alongside checking unsupervised runs and gating turns on test results with hooks. The course suits your situation, since it is written for developers moving from single prompts toward longer, less supervised, team-wide workflows.